The two values of `server.id_marker` (`CMA_SERVER__ID_MARKER`) produce two ID shapes on a self-hosted Claude Managed Agents server. The setting controls what follows the prefix in each ID that the server creates. `local`, the default, yields IDs such as `sesn_local_01…`. `none` yields IDs such as `sesn_01…`, which is the form that the hosted service uses. In the settings file, the hosted form is selected like this:

```yaml
server:
  id_marker: none
```